Eight stages carry a hypothetical research task from an employee's request to a consolidated answer, all handled by one agent. A user query comes first, followed by initial analysis and then skills in action. Task decomposition and planning leads into parallel tool execution, after which iterative analysis and refinement takes place. The last two stages are data synthesis and correlation and, finally, result generation. This sequence is the single-agent research example in Anthropic's guide "Building Effective AI Agents."